A `git push` that fails in a Cowork task may be blocked by the task's network restriction, and the same goes for Git LFS and SSH remotes. Cloning and fetching from GitHub still succeed in such a task. Nothing changed for a deployment that runs on the organization's own model provider. The clone-and-fetch-only rule for tasks with restricted network access was part of Claude Desktop v5.11492.0, dated 2026-11-12.